Rosa runs a small bakery and handles its online posting herself. She already uses Claude for other work, and a friend mentioned that an add-on exists for automating social media. Before trying it, she wants to know what kind of thing it is and who built it.

The add-on her friend meant is iHatePosting, a plugin listed in the Claude marketplace. Its maker is Parag Hasmukhbhai Gajera, whose name appears on the listing beside a link for viewing the plugin's code. The listing describes iHatePosting as a social media automation skill for the iHatePosting CLI, where CLI stands for command-line interface, a tool operated by typed commands. Rosa now knows that the plugin is a skill built around that command-line tool, and that Parag Hasmukhbhai Gajera is the person credited with making it.